A drug can be on the market in one region or indication while still in Phase II in the indication and region that matter for the asset under study. To make such a competitor read as Phase II, its stage is captured for the subject asset's own indication and region, with a source, and the higher stage elsewhere is noted separately. The rule belongs to enumeration in Anthropic's asset-comps skill (anthropics/life-sciences repository), which also captures each competitor's generic and, if applicable, brand name, its company or sponsor, its target and mechanism class, and its category.